# Claude Tag and the `availableModels` allowlist

Claude Code's server-managed settings can include `availableModels`, an allowlist of models. Administrators should not assume that the list governs Claude Tag, Claude in Slack. On the Team plan Claude Tag doesn't apply it. On the Enterprise plan Claude Tag applies it in some organizations and not in others.

**Organizations where the allowlist doesn't apply.** Claude offers the organization's full Claude Tag model list in two places: when a person asks it to switch models, and in the model selector for direct messages. Each scope (a channel, a workspace, or the organization) has a **Model** setting for new sessions, and Claude starts sessions on that model without comparing it to the allowlist. One place stays narrower: the **Model** picker in admin settings continues to list allowed models only.

**Organizations where the allowlist applies.** The effect depends on where the conversation happens.

- *In a channel,* the session runs as the agent identity that the organization provisioned, and the server-managed settings are not part of it. If someone asks for a model outside the allowlist, Claude may decline. The check doesn't always run, so a refusal is not guaranteed.
- *In a one-to-one direct message* from a member whose linked Claude account belongs to the organization, Claude runs on that member's own account. That account does receive the allowlist.

**A limit common to both cases.** Claude Tag offers only models that it supports. A model can be on the allowlist and still be missing in Slack.